**Anthropic Java SDK 2.53.0 and 2.57.0: API feature additions**

Version 2.53.0 of the Anthropic Java SDK, released 2026-08-07, added support for four API features: session budgets, the advisor tool, pinned inference location, and skills auto-loading from GitHub. Version 2.57.0, released 2026-08-19, added Managed Agents web search config and self-hosted sandbox memory.